Clear file naming is what the research-agent demo in Anthropic's anthropics/claude-agent-sdk-demos repository asks for when the agent saves a competitive analysis report, and the folder for it is `files/reports/`. The example pattern puts the company and the date in the file name. Both points come from the last line of the prompt for the `/competitive-analysis` slash command:

```
Save to files/reports/ with clear naming (e.g., competitive_analysis_[company]_[date].txt)
```